**Q: Apart from security worries, what did Anthropic find was holding small businesses back from adopting AI?**

A lack of AI fluency. Lina Ochman, Anthropic's Head of U.S. SMB, wrote in her September 10, 2026 article "What 1,000 small business owners taught us about AI" that the Claude SMB Tour opened her eyes to this barrier. She defines AI fluency as the ability to understand and use AI well. The tour was a series of free, half-day workshops in ten U.S. cities that drew more than 1,000 small business owners and operators. Ochman describes fluency as another barrier in addition to the data privacy, security and governance questions that were the first to be asked at every stop.